`version`, an optional field in a Managed Agents skill reference on Claude Platform, takes `"latest"` or a specific version number, and leaving it out means `"latest"`. A skill reference is an entry in the `skills` array of `agents.create()`. A specific number pins the agent to that version of a custom skill. The Skills API lists a skill's versions at `GET /v1/skills/{id}/versions` and fetches one at `GET /v1/skills/{id}/versions/{version}`. In this Python SDK example, `pinned_version` is a variable holding the chosen number:

```python
agent = client.beta.agents.create(
    name="Financial Agent",
    model="claude-opus-5-6",
    system="You are a financial analysis agent.",
    skills=[
        {"type": "custom", "skill_id": "skill_abc123", "version": pinned_version},
    ]
)
```